**Decision guide: does this objection let an activity skip privacy triage?**

This guide follows the `use-case-triage` skill in the privacy-legal plugin of Anthropic's claude-for-legal GitHub repository. The skill decides whether a processing activity can proceed or needs a PIA (Privacy Impact Assessment). It lists five situations that are not shortcuts to a PROCEED result: a claim of anonymization, similarity to existing processing, pilot status, reliance on a vendor, and the generation of inferred data. The three that concern the circumstances of the activity are handled as follows.

**If the team says "we already do something similar":**
The skill does not accept that as a triage. Processing that was never assessed cannot grandfather anything new. Compare the new activity with the old one on scale, purpose and data category. A material difference in any of these means Claude is to triage the activity fresh.

**If the team says "just a pilot":**
Check whether the pilot touches real user or employee data. When it does, the same triggers apply as for any other activity, and the skill gives it the same classification. Where that classification calls for a PIA, the pilot should have one.

**If the team says "the vendor handles all the privacy":**
Separate infrastructure from purpose. In the skill's view, the vendor runs the infrastructure, while the company remains the controller, meaning the party that determines the purposes of the processing. Check whether personal data flows to the vendor. If it does, a DPA (data processing agreement) is required, and the purpose still goes through triage.